**Q: In the rebalance review from Claude for Financial Advisors, what keeps a drift number in the memo from being measured against something different than the same number in the summary?**

A labeling rule handles this. The portfolio-rebalance-review skill in Anthropic's Claude for Financial Advisors plugin instructs Claude to attach a governing reference, meaning the yardstick a figure is judged against, to every drift, risk and concentration figure. Claude names that reference once, exactly as the drift analysis's Data Note labels it. It then repeats the identical string wherever a figure shows up: in the Step 2 drift tables, in the Step 5 rationale memo and in the Step 6 Executive Summary. The stated purpose is that a figure and its reference can't drift apart between different parts of the review.